**Giving an MCP server safe access to particular directories**

A server built on the Model Context Protocol (MCP) may need to work with files, and that access is safer when it is granted for chosen directories with security boundaries in place. Users also benefit when files are easy to discover. The MCP feature that provides directory access with both qualities is called roots.